Last quarter a solar installer paid for a complete test pass of its Claude-powered proposal writer and discovered afterward that the grader had been reading the wrong field. The developer has rebuilt the eval, a runner that feeds inputs to the app plus a grader that scores outputs, and wants no repeat.

An audit before the first paid full pass takes minutes and catches most wiring bugs. For a Claude API app the minimum is four checks:

1. Send an oracle (reference answers or a must-pass input) and a null (empty or constant output) through runner and grader, expecting ~100% and ~0%.
2. Give the model judge, if there is one, bad answers and confirm that it fails them.
3. Induce an API error and confirm that it lands as `status: error`, not `grade: 0`.
4. Compare the pilot run's noise floor with the change the team hopes to see.